Whether a `max_tokens: 0` prompt cache warm-up benefits extended-thinking requests on the Claude API has no documented per-model answer. Those requests set `thinking.type: "enabled"` (Claude 4.6 and earlier models and Claude Mythos Preview only), which the warm-up is not allowed to send. The outcome turns on the place in the prompt where each model renders its thinking configuration. A developer can settle it by testing: send the warm-up, make the first real request, and inspect `cache_read_input_tokens` in that request's response to see if the entry was read.